External Agents is a feature of Notion, the collaborative AI workspace, built on Claude Managed Agents, Anthropic's suite of composable APIs for building and deploying agents at scale. Product manager Eric Liu told Anthropic in a customer Q&A that every agent a user creates in it is locked down from a permission standpoint by default. A new agent starts private, and its creator has to share it explicitly.